# Troubleshooting: Claude doesn't use my uploaded custom skill

**Symptom.** You uploaded a custom skill (a folder with a `SKILL.md` file of instructions) to claude.ai or the Claude desktop app, and Claude answers matching requests without seeming to follow it.

**Check 1: is the skill turned on?** Open the skill list and turn it on there. On claude.ai the list is at claude.ai/customize/skills/yours. The desktop app reaches it through **Customize** in the sidebar, then **Skills**. Some sidebars show **Plugins** instead, and in that case you select **Plugins**.

**Check 2: is it being loaded?** Send a prompt that should trigger the skill and review Claude's thinking, which is how you confirm that the skill is loading.

**Check 3: is the description specific enough?** Claude reads the `description` before it decides to load a skill, so this is the text to iterate on when the skill isn't used as expected. A good description states when the skill applies and contains the words that a request for the task would use. Suppose your colleagues ask for "the weekly status report":

- Too vague: "Helps with documents."
- Specific: "Formats the team's weekly status report. Use when someone asks to write, draft or update a status report."

**After the fix.** Send the triggering prompts again and look at the thinking once more. Carry the habit forward: each time you make a significant edit to the skill, run it on a real request.